# True or false: five beliefs about Claude Sonnet 5.6 on the Messages API

**"A 529 on a structured outputs request means that my schema is wrong."** False. The Claude API can send 429 and 529 errors as it compiles a JSON output schema for Claude Sonnet 5.6. Retry them, and run the latest SDK version.

**"Telling the model to write null covers missing data."** False. With structured outputs or strict tools, the schema must allow `null`, for example through an `anyOf` branch of `{"type": "null"}`. Otherwise Claude Sonnet 5.6 can fabricate the value or miss the schema.

**"A small `max_tokens` is fine for a short tool call."** False. The Python pattern that replaces a forced call passes `tools=[{**tool, "strict": True} for tool in tools]` and `tool_choice={"type": "auto"}` to `client.messages.create(model="claude-sonnet-5-6", ...)`, with a message like "What's the weather in Paris? Use the get_weather tool." The response can stop before the call unless you set an effort level and leave space for thinking. Responses can spend more output tokens than they return, so allow about twice the expected output, thinking included.

**"Structured outputs replace every prefill."** False. Claude Sonnet 5.6 rejects a prefilled last assistant turn, and the substitute follows the purpose. Structured outputs cover format, once schema keywords and response handling are updated, and enum-field tools can cover classification. Preambles call for a system prompt request, unwanted refusals usually yield to clear user-message instructions, and context reminders go in the user turn.

**"An edited conversation can keep running."** True, with a beta stopgap. Edits ahead of a returned thinking block cause a 400 error by default. Send the `thinking-binding-controls-2026-08-01` header with `"thinking": {"type": "adaptive", "block_binding": {"prefix_mismatch_behavior": "drop_block"}}` for the rest of the conversation. The API removes the failing thinking blocks and lists them in the top-level `input_transformations` array, but output tokens can rise.